`meeting_uuid`, `session_id` and `rtms_stream_id` are the three ID fields named for Zoom RTMS in the RTMS 5-Minute Preflight Runbook, part of the partner-built Zoom plugin in anthropics/knowledge-work-plugins. Meetings and Webinars use `meeting_uuid`. The Video SDK uses `session_id`. For stream context, the runbook says to take `rtms_stream_id` from the payload. It warns that picking the wrong ID field commonly breaks the handshake or the signature.